The `CountTokens` API from Amazon Bedrock is how token counting works for Claude on the `bedrock-runtime` endpoint. You call it with an AWS SDK, since it is one of Bedrock's own APIs. Availability is limited to select models, so do not assume that every Claude model on `bedrock-runtime` can have its tokens counted this way.